A wedding planner has a seating-chart artifact open in Claude and wants the table labels reworded, but she cannot tell where to type the request without going back to the conversation. In Anthropic's beta for asking Claude from inside an artifact, announced November 30, 2026, the steps are short. She selects the Claude icon in the corner of the artifact, then types what she would like changed, such as new wording for the labels. Two conditions apply. The artifact has to be eligible for the feature, and it has to be one she can edit. An artifact that fails either condition does not qualify for this route. The beta itself was rolling out to some Pro, Max, and Ultra accounts, so her account also needs to be included.